Users of an interactive fiction app reported two oddities: some chapters came back completely empty, and others stopped mid-scene. The developer had been saving the half-chapters to the story and assuming the empty ones used none of his request allowance.

Both are refusals from the Claude Messages API, marked by `stop_reason: "refusal"`, and they differ only in timing. A refusal that arrives before any output has empty `content`, leaving nothing to keep. One that arrives partway through has `content` holding the blocks produced before the refusal. Those blocks are incomplete and should be discarded, so the half-chapters don't belong in the saved story.

His allowance assumption was also wrong. A refused request counts against rate limits in either case, early or partway, so the app's request throttling should count empty refusals alongside all other calls.